**I was looking at the Folder plugin in the Claude Marketplace and assumed it's only a connector, with nothing else bundled. Is that right?**

No, the connector is one of seven included items. The Folder plugin's listing shows a connector named Folder, which connects to `mcp.folder.dev`, and six skills alongside it:

- `folder-artifacts`
- `folder-files`
- `folder-onboarding`
- `folder-selling`
- `folder-sharing`
- `folder-websites`

Each skill's description names an area of work and the kind of request it is meant for. For example, `folder-files` handles finding, reading, saving and editing files, while `folder-websites` handles putting a folder online as a site and taking it down.